To learn when Anthropic uses his encryption key, the developer of a beekeeping journal app considers logging a timestamp for each Claude API request and treating those as key activity.

His cloud provider keeps the real record. After a customer-managed encryption key (CMEK) is attached to a Claude Platform workspace, Anthropic's calls to the key appear in the provider's audit log once the key takes effect. The Claude Console message **Workspace settings updated.** follows the attachment, and the log entries depend on the key taking effect.

For a Google Cloud KMS key, the place to look is Cloud Logging. It records Anthropic's use of the key when Cloud KMS Data Access audit logs, both Data Read and Data Write, are turned on. They are off by default, so he should enable them before starting the setup.